**Which Claude releases mattered most to Lovable?**

Alexandre Pesant, who leads product at Lovable, singled out two in Anthropic's case study on the company. About the earlier one, he said, "Claude Sonnet 3.5 was the first model that made agents work." About the later one, he said, "Claude Opus 4.5 was the next big step change in reliability on long-horizon tasks, unlocking a new class of projects." Both statements are Pesant's assessment from Lovable's experience. The case study presents these releases as turning points in what Lovable's users could build on the platform.